**Joining hook data with Claude Code OpenTelemetry events**

Suppose a hook in Claude Code saves details about tool calls, and the same calls also reach a telemetry backend through OpenTelemetry. Lining up the two data sets needs a key that both sides share for each invocation. Hooks receive an identifier for the call, and the `claude_code.tool_result` event, logged once a tool has finished running, carries the identical value. That shared key is `tool_use_id`, which is unique per tool invocation.